The number of tool calls in a Claude Sonnet 5 agent trace can rise or fall with configuration. Out of the box, the model is quicker than Claude Sonnet 4.6 to use tools and to loop back and verify its own work. It considers searching and calling tools less often once thinking is disabled. For agentic search and coding, substantially heavier tool use comes from the effort parameter, specifically its `high` and `xhigh` levels.